**Seeing the versions of an agent from Go**

To see which versions exist for a given agent, a Go program needs the Claude API endpoint GET /v1/agents/{agent_id}/versions. The Anthropic Go SDK wraps that endpoint in its beta namespace and hands back a `*pagination.PageCursor[anthropic.BetaManagedAgentsAgent]` along with an `error`. The versions group holds no get, update or delete call, so listing is the single operation available there. The method is `client.Beta.Agents.Versions.List`.

```go
// params is an anthropic.BetaAgentVersionListParams
page, err := client.Beta.Agents.Versions.List(ctx, agentID, params)
```